# Design note: supporting a customer-held EFS bucket on Amazon Bedrock

**Context.** Our platform serves Claude to end customers through Amazon Bedrock and offers Enterprise Frontier Safeguards (EFS), under which retained prompts and responses are kept in customer-controlled storage. One eligible end customer will hold its own S3 bucket and KMS key, so it will also review Safety Cases. The bucket and key come first; onboarding for this customer starts after they are set up.

**Access we request.** We have to save the customer's bucket on their Bedrock project, and our AWS role needs permissions from them for that. On S3 we ask for `s3:GetObject` and `s3:PutObject`, limited to `amazon-bedrock-retention-storage-validation/*`. On the key we ask for `kms:GenerateDataKey` and `kms:Decrypt`.

**Notifications.** Because the customer holds the bucket, they set up its S3 event notifications. Our handoff checklist names both prefixes, `review-cases/` and `review-notices/`, so that a Safety Case doesn't go unnoticed.

**Prompt construction.** When the end customer holds the bucket and key, the transcripts they receive contain neither our system prompt nor our tool definitions. Our prompt builder currently inserts text written by the customer's users into the system prompt. Their reviewers would not see that text, so it must come out of the system prompt before launch.

**Onboarding order.** We run the same opening sequence as for every EFS end customer: check eligibility, create a user profile that identifies the customer to Anthropic, wait for Anthropic's approval, create a Bedrock project for this customer alone, and link that project to the profile.